**What happens to my widgets if I downgrade my plan?**

*I have a digest widget with a scheduled task and I'm thinking about switching plans.*

Custom widgets made with Claude for iOS are in beta on Pro, Max, and Ultra. If you change to a plan without widgets, the widget says "This widget isn't available for this account" the next time you open the Claude app.

The scheduled task depends on your new plan. On a plan with no scheduled tasks, the widget's task is saved but won't run. On a plan that does have scheduled tasks, delete the task under Scheduled, since each run counts toward your usage limits.